**An outbound request needs a secret: what to store in the vault**

Picture an agent on Claude Managed Agents sending requests to an outside service, where each request has to carry a secret. The beta vault feature covers this case by substituting the stored secret into the outbound request at egress. The credential type with that behavior is `environment_variable`. It differs from the vault's other contents, which are MCP OAuth credentials and MCP static bearer tokens. The developer adds it to a vault, the container of Anthropic-managed credentials, and names that vault in the session's `vault_ids`.